Helping electrical engineers design circuit boards that are ready to fab in hours is the aim of a toolchain that treats board design as a software problem. The approach borrows the techniques that make software engineers more efficient with tools like Claude Code and applies them to electrical engineering. The company behind it, as Anthropic described in December 2025, is Diode Computers, which uses AI to design and manufacture custom circuit boards.